A developer building a gardening forum has a moderation call that answers only yes or no, and the moderators complain that a mildly rude remark looks the same as a serious threat. Risk-level moderation with Claude fits here. The prompt sent through the Claude API contains three things: the message, the unsafe categories, and instructions for judging risk. An example scale runs from 0 (no risk) through 1 (low) and 2 (medium) to 3 (high). The prompt then asks for a JSON object in this format, shown as it appears inside a Python f-string:

```python
format_instructions = f"""Respond with ONLY a JSON object, using the format below:
{{
  "risk_level": <Numerical field denoting the risk level>,
  "categories": [Comma-separated list of violated categories],
  "explanation": <Optional. Only include if risk level is greater than 0>
}}
Do not include markdown formatting or code fences in your response."""
```

Because `explanation` is optional, the forum's Python code reads it with `assessment.get("explanation")`, where `assessment` is the parsed JSON reply.